**Letting the scanner read a shared library without reporting on it**

Aisha's team owns six services that all depend on two libraries maintained by another department. She wants the vulnerability review to understand those libraries, but she doesn't want a pile of issues in code her team can't change.

Claude Security (beta, Enterprise plans) lets each repository in a project take one of two roles. An in-scope repository is scanned and its findings are reported. A context-only repository is read during scans, but no findings are reported in it. On the project's Resources tab, where repositories are managed, Aisha sets the six services as in scope and the two libraries as context only. That fills the project: the limit is eight repositories, and both kinds count toward it. A ninth repository would not fit, even as context only.